**Someone told me that pinging the prompt cache to keep it alive always beats paying for the 1-hour duration on Claude Opus 5.5. A reviewer approves every step in my workflow. Does the advice hold?**

It doesn't hold if every approval takes more than 5 minutes. On Claude Opus 5.5 and Claude Sonnet 5.5, use the 1-hour duration when a pause of more than 5 minutes precedes every turn and few pauses exceed an hour.

Keep-alive requests, the pings that refresh the 5-minute cache, go out every 4 minutes, so longer waits need more of them. With a pause before every turn, Anthropic measured them costing a few percent more than the 1-hour duration at 6-minute pauses and over 50% more at 45-minute pauses, on both models.